The IT lead at an architecture studio set `autoModeEnabled` to `false` when deploying Claude Desktop on Claude Platform on AWS. She assumed that this meant no automated check would look at the terminal commands Claude wants to run, and she is now searching the settings for a switch that confirms it.

She won't find one. From Claude Desktop 19.39161.1 onward, a Claude-tab session in **Manual** mode asks the inference provider to review two things: the shell commands that Claude runs and the sub-agents that Claude starts. This review happens even when `autoModeEnabled` is `false`, and Claude Desktop has no setting that disables it. In her deployment the inference provider is Claude Platform on AWS, which Anthropic operates, so she should plan for the review as part of Manual-mode sessions on these versions.